With her end state chosen, her correctness rules written and her approvals lined up, a tech lead at a retailer now wonders what will actually produce the rewritten code. Anthropic's forward deployed engineers answer this in Step 5 of their six-step process, "Build and refine the agentic workflow," from the September 2026 article "How to prepare for AI-driven code modernization projects." The team uses Claude Code to develop a customized dynamic workflow for modernizing its codebase. This workflow spreads the modernization across many smaller parallel subagent workstreams that produce the changes. It is built around three things: the target (the required tech stack and behavior), the certificate (the conditions for a correct change) and the promotion policy (the path by which certified changes reach production). The authors recommend the code modernization plugin as the starting point.